To save money in staging, the developer of an amateur-football recap generator fills every model slot from one environment variable, set to `claude-haiku-4-5-20251001`. Both the writer and the model it turns to for guidance become Claude Haiku 4.5, and the Messages API answers with a `400 invalid_request_error` naming the pair.

The confusion is understandable. Claude Haiku 4.5 is a supported model for the advisor tool (beta) on the Claude API and on Claude Platform on AWS. Still, the executor, which does the work, and the advisor, which it consults, must form a valid pair, and a Haiku 4.5 executor can't take Haiku 4.5 as its advisor. The one Haiku advisor it accepts is Claude Haiku 5.5.

Staging needs a second variable: keep Haiku 4.5 in the top-level `model`, and put `claude-haiku-5-5` in the `model` field of the `advisor_20260301` tool.